`--program-identifier anthropic-zdr-platform` points an `aws bedrock` command at the AWS trusted access program for zero data retention (ZDR). A company uses this program to offer ZDR on Claude to its own customers, called end customers, through Amazon Bedrock. The commands that request access, read the status and opt in each carry the flag together with `--region us-east-1`, as in this status check:

```bash
aws bedrock get-trusted-access-program \
  --program-identifier anthropic-zdr-platform \
  --region us-east-1
```

Console users see the same program under **Trusted access programs**, on the card titled **Zero Data Retention for Platforms**.